A product manager at a tutoring startup wants students to test their camera before joining and to chat with tutors, but the company isn't on a paid plan and she wants recording and live captions left off for now.

In the Zoom Video SDK UI Toolkit, features are turned on or off in the `featuresOptions` object of the session config, each with an `enable` flag. The Zoom plugin's pre-built video UI guide shows the keys `preview` (a pre-join device check), `video`, `audio`, `share`, `chat`, `users`, `settings`, `virtualBackground`, `recording`, `caption` and `theme`. It notes that `recording` and `caption` require a paid plan.

```javascript
const config = {
  // ... other config
  featuresOptions: {
    preview: { enable: true },        // Pre-join device check
    video: { enable: true },
    audio: { enable: true },
    chat: { enable: true },
    recording: { enable: false },     // Requires paid plan
    caption: { enable: false }        // Requires paid plan
  }
};
```